How should a contractor handle sign-off when tuning a property manager's tenant-messaging assistant for lower Claude API spend? The work needs a reference measurement plus a check after every change, and the client dislikes surprise charges but also travels often and replies slowly.

Each of those runs calls the model and spends real API money, so explicit approval is needed. It can take either of two forms. In the first, the contractor asks before each run, the baseline and every lever's validation pass, stating its expected cost. In the second, the client approves a single measurement budget once, and that budget covers all the runs.

For this slow-replying client, the single measurement budget avoids stalls between runs. It authorizes measurement only: tradeoff levers such as effort or model choice still need the client's explicit acceptance, with their measured quality cost shown.